How dangerous a contract term is legally and how much it gets in the way of the business are scored independently. Business friction runs from 🟢 Invisible through 🟡 Confuses customers and 🟠 Slows deals to 🔴 Blocks deals. Legal risk runs from 🟢 Low through 🟡 Medium and 🟠 High to 🔴 Critical. Each playbook deviation receives both ratings under vendor-agreement-review, the vendor contract skill in the commercial-legal plugin of Anthropic's anthropics/claude-for-legal repository.